Can the results arrive any time in the next 24 hours? For a Claude workload where the answer is yes, such as classifying a backlog of documents that nobody needs this minute, the same quality is available at half the price. The route to that 50% saving is the Batch API on Claude Platform. Requests that need a response right away do not fit its turnaround.